# Design note: grouping Compliance API activities by subject

**Goal.** An internal dashboard groups activities from GET `/v1/compliance/activities` by the thing each one describes. The top-level `id` belongs to the activity itself, so the grouping key has to come from a type-specific field.

**Claude Code sessions group on `session_id`.** Values look like "cse_01HX...". The group includes `ccr_session_feedback_submitted`, which records a user sending feedback about the session to Anthropic along with either part of its transcript or the ID of a model response in it. It also includes `ccr_session_deleted`, which the dashboard uses to label the session as deleted.

**Conversations group on `claude_chat_id`.** When a user updates the settings for a conversation, the feed records `claude_chat_settings_updated` with a tagged ID such as "claude_chat_01HX...".

**Files link on `file_id`.** A `ccr_session_file_added` activity for a Files API file carries an ID such as "file_01HX...", and that file's `platform_file_uploaded` activity has the identical value. The link is unavailable for files not uploaded through the Files API, since the field is omitted for them.

```python
def subject(a):
    t = a.get("type")
    if t in ("ccr_session_feedback_submitted",
             "ccr_session_file_added",
             "ccr_session_deleted"):
        return ("session", a["session_id"])
    if t == "claude_chat_settings_updated":
        return ("chat", a["claude_chat_id"])
    return None
```

**Known limit.** Feedback and file counts are shown as "recorded", never as totals. Some feedback reports produce no `ccr_session_feedback_submitted` activity, and some added files produce no `ccr_session_file_added` activity, so a zero on the dashboard does not establish that nothing was sent or added.